Two people on the same infrastructure team have opposite wishes. Hana wants Claude Code to ignore whatever certificates have piled up in her laptop's operating system, while Dmitri wants it to follow the list his desktop team maintains in the OS.

Both can use the Claude Code variable `CLAUDE_CODE_CERT_STORE`, which selects the sources of trusted Certificate Authority (CA) certificates. Hana trusts only the Mozilla CA set shipped with Claude Code:

```bash
export CLAUDE_CODE_CERT_STORE=bundled
```

Dmitri trusts the operating system's certificate store in place of the bundled set:

```bash
export CLAUDE_CODE_CERT_STORE=system
```

Dmitri's setting has one exception: if the OS store holds no usable certificates at all, Claude Code uses the bundled set. Each of them exports the variable before launching, since Claude Code reads shell variables once at startup.